# Version notes: how MCP diagnostics changed across Claude Code releases

What Claude Code reports about a failing Model Context Protocol (MCP) server depends on the installed version. These are the boundaries to know when your output doesn't match what you expected.

**Before v2.1.191.** An HTTP server that returned `404` produced a generic `Error POSTing to endpoint` message that didn't include the URL.

**Before v2.1.219.** Two things differed. The "MCP endpoint not found" message for a `404` included the URL's path as well as its origin, whereas later versions name the origin alone. The `Failed to connect` status also appeared bare. Later versions of `claude mcp list` and `claude mcp get <name>` add the HTTP status or error code and the server's error text, which often identifies a missing header or a rejected token.

**Before v2.1.285.** For a stdio server (one that runs as a local process) saved without a `type` field, such as a hand-written `.mcp.json` entry, `claude mcp get` printed no `Command` line. That line matters when the server's command works in your terminal but not in Claude Code. A stored command that differs from what you typed suggests an omitted `--` separator before the server command, fixed by removing the server and re-adding it with `--`. On these versions, run `claude mcp list` to see the command line.

**Before v2.1.299.** Some connections to HTTP servers that were up timed out at startup whatever the value of `MCP_TIMEOUT`, the environment variable that sets the startup limit. If raising the limit doesn't help on such a version, update Claude Code.

**Before v2.1.302.** The `/mcp` panel showed `tools fetch failed` for a server on protocol revision 2026-07-28 whose replies left out `resultType`, `ttlMs`, or `cacheScope`. Updating Claude Code is the fix here too.